**Seeing what a memory store contains on Amazon Bedrock**

To find out which memories a single memory store holds, a developer using the Claude API beta on Amazon Bedrock sends a GET request to `/anthropic/v1/memory_stores/{memory_store_id}/memories`. Each response carries one page of the store's memories, so a large store takes several calls to read through. This operation is called List Memories.